**Q: Tenant-level lock in Claude for Government Config: who does it cover? Can a group get around it?**

It covers everyone in the tenant, and no group can get around it. When a tenant administrator expands a setting on the tenant Config page, chooses **Must use this value** and saves, the setting becomes read-only for every organization. It is also read-only at both group levels, meaning tenant-wide group settings and organization group settings.

This is the widest reach a lock from your own tenant can have. A lock set on a group's setting is narrower, since it reaches only the people that group's settings apply to.